"How Anthropic's marketing team uses Claude Cowork" is an Anthropic webinar available on demand. Austin Lau, who works in growth marketing at Anthropic, explains how he decides which work belongs in Claude Cowork and which belongs in chat. He then demos three of the workflows that he runs every week in Cowork: a morning briefing, a Google Ads search term audit, and a live reporting dashboard. The featured speakers are Lau and Emily Holman, who works in product marketing at Anthropic.